**Controlling the protocol question**

Two colleagues have opposite wishes for Claude Code v2.1.323 or later. Leila upgraded her stdio Model Context Protocol (MCP) server, yet it still connects on the earlier handshake. Sam wants Claude Code to quit asking his servers whether they support protocol revision 2026-07-28.

The `MCP_PROTOCOL_NEGOTIATION` environment variable serves both:

```bash
# Leila: upgraded stdio server still on the earlier handshake
export MCP_PROTOCOL_NEGOTIATION=auto

# Sam: stop asking servers about the revision
export MCP_PROTOCOL_NEGOTIATION=legacy
```

Leila has one check to make first. Channels are MCP servers that push messages, such as Telegram or webhook events, into a session. She shouldn't set `auto` if her session uses channels, because that value can stop channel messages. In compatibility mode (`MCP_SDK_GENERATION=v1`), every server uses the earlier handshake whatever value is set.